Team shapes, the different ways of arranging several models on one task, lost every measured comparison against a single strong model running at the right effort level. The comparisons were made on representative benchmark evals and judged on the cost-score plane, which weighs a configuration's cost together with its eval score. For a developer reducing the cost of a Claude-powered app, the finding indicates what shape of result to expect. It does not replace measurement, so the comparison should be run again on the app's own eval.